No calendar date makes a month of Claude Enterprise cost and usage figures final. Numbers for March can still change after March ends, so a stored copy may not match a later request for the same period. One signal helps with the most recent data: cost and usage responses from the Claude Enterprise Analytics API include `data_refreshed_at`. Anything later than that timestamp is incomplete, and usage or cost from before it might also be missing in part.